**I administer our company's Enterprise plan and we never picked a setting for Claude Sheets. Does it stay off until we enable it?**

Not if your organization is eligible. Anthropic announced that on Enterprise plans, Claude Sheets, the feature in which Claude builds shared, editable spreadsheets from a chat, would turn on by default on January 6 for eligible organizations that hadn't chosen a setting. The default applies under both conditions: the organization is eligible, and it has made no choice about the setting. To find out whether yours qualifies, check the Help Center, which lists which organizations can use Claude Sheets.